# Questions and answers on operating the claude-quickstarts Docker sandbox demo

These answers concern the self-hosted Docker demo in Anthropic's claude-quickstarts repository, where a host poller (`ant beta:worker poll`) launches one container per managed-agent session.

**Why does the agent pin a toolset?**
A server-default toolset includes tools that the worker does not own, and the session stalls on them. The demo's agent avoids this by pinning `tools: [{type: agent_toolset_20260401}]`, the toolset that `ant beta:worker run` serves.

**How do I change the agent?**
Edit its file and run `ant apply` again. The result is a new version of the same agent, since `claude-lock.json` remembers which resources the files became.

**Should `claude-lock.json` be in version control?**
In a project of your own, the demo's README says to commit it. The claude-quickstarts repository ignores the file only because every reader creates their own resources.

**Can one poller serve two sessions at once?**
No. The `ant` CLI stops a work item as soon as the `--on-work` script returns, so `on-work.sh` has to stay attached to its container until the container exits. Run `./start.sh` in as many terminals, or on as many hosts, as you want concurrent sessions. The environment is a queue and distributes sessions across them.

**Are files lost when a container exits?**
Files in `/workspace` are kept, because it sits on a per-session volume called `shs-ws-<session_id>`. Send another message with `ant beta:sessions:events send` and a new container continues with that same directory. Use `docker volume rm` to delete the volumes of dead sessions.